**`client.organization().service_accounts().workspaces()` in the Anthropic Rust SDK**

This nested accessor manages the workspaces of one service account. Calling `list(WorkspaceListParams)` issues `GET /v1/organizations/service_accounts/{service_account_id}/workspaces` and, once awaited, returns `Page<ServiceAccountWorkspaceMember>`. Calling `add(WorkspaceAddParams)` issues a `POST` to that path and returns one `ServiceAccountWorkspaceMember`. For `remove(WorkspaceRemoveParams)`, the path gains a workspace ID: `DELETE /v1/organizations/service_accounts/{service_account_id}/workspaces/{workspace_id}`, with `WorkspaceRemoveResponse` as the result.

```rust
// params: WorkspaceListParams; awaiting returns Page<ServiceAccountWorkspaceMember>
client.organization().service_accounts().workspaces().list(params).await
```